Two different questions about Anthropic's text watermark, which text from supported Claude models carries, lead to two different pages. An engineer asking whether a particular Claude model or platform is covered will find the list in the support article "How Claude marks AI-generated content." Someone who instead wants background on the watermark itself should turn to Anthropic's post titled "How Claude's text watermark works."